A developer can have Claude Code keep revising a feature's implementation until every test passes, provided the tests exist first. Getting there starts with showing Claude the files that matter, then having it think up test cases that would validate the feature. The developer picks the most relevant of those cases, Claude writes them, and only then is Claude asked for code that passes them. This four-step sequence is Claude Code's test-driven development workflow.